Events can arrive in a surprising order for code that handles subagent calls in Claude Managed Agents (beta, async tools): a copied error result may precede the call it belongs to, and a call with a result shouldn't be started. The copy is made when the developer denies a waiting subagent call or the server closes it, and it might be missing if the subagent's thread is archived. Server-written results themselves appear on the subagent's stream. The place where both the waiting call (without delay) and the copy appear is the primary thread's stream.